The bucket-and-key holder is a role that an Enterprise Frontier Safeguards (EFS) platform on Amazon Bedrock assigns for every eligible end customer. The platform, a company serving Claude to its own customers, decides whether it or the customer holds the S3 bucket and KMS key. That decision is made customer by customer, and it settles more than storage, because the party holding the bucket and key is also the party that reviews Safety Cases.